An e-commerce platform team wants its deploy pipeline to tighten how fast a product-review moderation service may call Claude during sales events, with no one clicking through web pages at midnight.

The Rate Limits API on Claude Platform covers this. It reads the current rate limits of the organization and of its workspaces, which are the subdivisions that separate projects or teams, and it sets rate limits on a workspace. Workspace rate limits can apply to requests per minute, input tokens per minute, or output tokens per minute.

One behavior matters for automation. A workspace value higher than the organization's is not refused: the API stores it, and then enforces whichever of the two is lower. A successful write is no proof that the service gained capacity. The pipeline should read the organization's limit first and compare it with the value that it intends to set.